November 1, 2024, is the date on the update in which Anthropic reported general availability for a feature it had introduced in preview on July 10, 2024. The update was placed on the original announcement, "Fine-tune Claude 3 Haiku in Amazon Bedrock," and it reads: "Fine-tuning Claude 3 Haiku in Amazon Bedrock is generally available."